Newly hired as security lead at a logistics firm, Priya inherits a Claude Enterprise deployment and has no idea whether her predecessor set it up sensibly. Clicking through every setting one by one would take the afternoon. The security center, which Anthropic announced in beta on November 5, 2026, puts that review on one page in Organization settings. It compares the organization's security settings for chat, Cowork, and Claude Code with Anthropic's recommended configuration. Each control lists its current value, the recommended value where Anthropic has one, and a link to the setting where it can be changed. The page also shows which settings are new or recently changed. Priya can open Organization settings, read down the controls, and follow the link beside any value she decides to adjust.